Gareth reviews game code with Claude Code, which splits the work among subagents, the helper agents it delegates tasks to. One helper's findings seemed thinner than the rest, and he wanted to know what it had run on. He had been asking each helper to state its model at the top of its report.

Claude Code shows this information itself. Version 2.1.243 (August 25, 2026) added the model, and the effort level, that each subagent ran on to `/tasks` and to the agent detail dialogs. Gareth types `/tasks` or opens the detail dialog for the agent in question and reads both values there. He can then compare the thin report's model and effort level with those of the other subagents and remove the extra instruction from his prompts.